**Using Snowflake in a Claude Tag thread that was already open**

If a thread was already under way when an admin connected Snowflake, the user should name the service and ask Claude to use Snowflake. That step applies to existing Claude Tag threads. A thread started afterward, in a channel with the connector on, needs no such request, because it picks up the Snowflake connector automatically.